`updateWorkspaceSettings` is the Zoom Rooms API operation that updates workspace settings with a PATCH request. The partner-built Zoom plugin's `rooms.md` reference (anthropics/knowledge-work-plugins) also lists a photos path, where POST adds a workspace photo and DELETE deletes photos, and a per-user calendar path, where GET gets and POST sets the workspace calendar free/busy event.

```
PATCH  /workspaces/settings
POST   /workspaces/settings/photos
DELETE /workspaces/settings/photos
GET    /workspaces/users/{userId}/calendar/settings
POST   /workspaces/users/{userId}/calendar/settings
```